Only two operations matter to a meeting-booking app: looking up events and adding one. Its calendar server, reached through the Claude Messages API's beta MCP (Model Context Protocol) connector and named `google-calendar-mcp` in `mcp_servers`, offers more tools than that. The app can disable all tools by default and then re-enable the pair it needs:

```json
{"type": "mcp_toolset", "mcp_server_name": "google-calendar-mcp", "default_config": {"enabled": false}, "configs": {"search_events": {"enabled": true}, "create_event": {"enabled": true}}}
```

A toolset built like this is an allowlist.